**Q: Returning `structuredContent` from an MCP tool. Do I still need a text block?**

You should include one. The mcp-builder skill's guide to v2 of the MCP TypeScript SDK, in the anthropics/skills repository, reports that the MCP spec says a tool result with `structuredContent` SHOULD also carry the same data serialized as JSON in a text block.

For a tool whose `response_format` argument offers both formats, the guide turns that into two rules. In JSON mode, put the data in `structuredContent` and use its `JSON.stringify` as the text. In Markdown mode, return only the Markdown text, with no `structuredContent` alongside it.